**Our Bedrock workload runs on Claude Opus 5.5 and zero data retention is a firm requirement for us. Can we upgrade to Claude Opus 5.6 now?**

Wait for confirmation. If you need zero data retention on Amazon Bedrock, stay on Claude Opus 5.5 until your AWS or Anthropic account team confirms your account for Claude Opus 5.6.

The reason is that Claude Opus 5.6 is a Covered Model, a category that requires 30-day data retention unless you qualify for zero data retention. For an unconfirmed account, Claude Opus 5.6 runs only in a mode that retains prompts and responses, and Bedrock rejects requests to it if retention is off. Keep calling Claude Opus 5.5, for example with `global.anthropic.claude-opus-5-5`, and ask your account team whether you qualify.